**Collecting a week of corrections into one skills pull request**

Over a week, people in a channel may correct Claude several times, and asking for a skill fix after each correction is only one way to capture them. Claude Tag can instead review its mistakes on a set day and gather the fixes into a single pull request to the skills repository:

```text
@Claude every Friday, review what you got wrong in this channel this week and open one PR to the skills repo with the fixes.
```

A scheduled instruction like this is called a routine.